The `managed-agents-2026-04-01` beta header is what gives a client access to dynamic workflows in Claude Managed Agents. Dynamic workflows lets an agent write workflows, which are programs that run many agents and combine their results, and lets it start workflow runs, each of which executes one workflow. Both are in beta, and the header is required to use them, whichever model the agent uses.